**`get_page_text`: input and output**

`get_page_text` has a single input, the optional `tab_id`, which defaults to the active tab. Its result is the page's visible text as plain text, with priority given to the main article content. That makes it a fit for articles, documentation and other pages made mostly of text. It is among the page-reading members of the Claude API's browser use tool, `browser_toolset_20260801`, and your application produces the output. Build it from what the page renders rather than raw DOM source, so hidden text doesn't reach Claude, and treat the content as untrusted input.